The Career Action Tracker and the Skills Portfolio Log are the two documents Claude builds from a single prompt in Claude Academy's career planning use case. The tracker is a DOCX file that looks forward and tells the person what to build next. The log is an XLSX workbook that looks backward, recording work already completed so it can be mined for resume bullets and cover letters. Claude makes both after analyzing the person's resume against their target jobs.